**Amazon Cognito and `NO_PROXY` on the Claude apps gateway**

Amazon Cognito needs one extra change when it is the identity provider (IdP) for a Claude apps gateway that connects to the IdP by hostname (`CLAUDE_GATEWAY_IDP_CONNECT_BY_HOSTNAME=1`, v2.1.331 or later). That mode hands the forward proxy the IdP's hostnames and requires the IdP's hosts to stay out of `NO_PROXY` and `no_proxy`. The suffix entry `.amazonaws.com` matches Cognito, so write each AWS entry in both variables as a full hostname.